A travel agency's developer wants an assistant that opens hotel partners' websites, fills in date fields and reads the availability shown. Everything happens inside web pages, and his hand-written scrapers break whenever a partner redesigns a form. He has chosen Claude Sonnet 5 and is deciding which tool to give it.

Claude Sonnet 5 supports the browser use tool, identified as `browser_toolset_20260801`, which is meant for tasks inside webpages. That matches the agency's work, since each step takes place on a site. The model separately supports computer use, through the `computer_toolset_20260801` toolset and the `computer_20251124` tool version. The two toolset names share the date suffix `20260801`, so the prefix is the part to check: the webpage tool is the one that starts with `browser_toolset`.